Reading the `status` of a Connector Request does not reveal whether members are blocked from asking for that directory connector in claude.ai, because blocking is independent of that field. A connector can even be blocked when no member ever requested it. In the beta Connectors API, available only to Claude Enterprise organizations, the object that records this state is the Connector Request Block.